**Q: I've always left the number of themes open when asking for an interview synthesis, so I don't bias the result. Shouldn't I do the same when prompting Claude?**

Claude Academy's interview synthesis prompt for Claude Cowork does the opposite on purpose and asks for 5-7 themes. A range like five to seven forces real clustering, where an uncapped request invites a laundry list of observations. Two other instructions in that prompt are worth keeping for similar reasons. Requesting verbatim quotes (2-3 per theme) attributed to participant ID means the evidence remains in the participants' own words, each quote tied to whoever said it. Finishing with the questions the team hasn't yet answered makes the findings doc point to what should be studied next.